# Terminal first, browser second: preparing an Idira SWA provider for Claude

Secrets Manager from Idira (the company previously called CyberArk) implements SPIFFE as Secure Workload Access (SWA). A workload holding an SWA-issued JWT-SVID swaps it for an Anthropic access token through Workload Identity Federation. Three requests come before any clicking in the Claude Console.

The first is authenticated. Substitute your tenant subdomain for `acme` and your trust domain name for `prod.example.com`, and put a Secrets Manager access token in `TOKEN`:

```bash
curl -sS "https://acme.secretsmgr.cyberark.cloud/api/swa/trust-domains/prod.example.com" \
  -H "Authorization: Token token=\"$TOKEN\"" \
  -H "Accept: application/x.secretsmgr.v2+json"
```

Copy `jwt.discovery_endpoints.oidc_discovery_url` from the response. Cutting `/.well-known/openid-configuration` off its end produces the issuer URL.

The second request goes to your full `oidc_discovery_url`. Send it from a machine outside your network, without credentials, to confirm that Anthropic can fetch the trust domain's public keys:

```bash
curl -sS "https://acme.secretsmgr.cyberark.cloud/api/swa/trust-domains/prod.example.com/.well-known/openid-configuration"
```

Compare the returned `issuer` with your issuer URL; they must match exactly. The third request targets the document's `jwks_uri`, and `keys` in that reply must not be empty. A failure in either of these two requests is a reachability problem to resolve first.

Then switch to the browser. SWA is added as a Custom OIDC provider: open the Workload identity page at `platform.claude.com/keys/workload-identity` and click **Connect workload**, **New provider** and **Custom OIDC** in that order. Your account needs permission to create federation issuers, federation rules and service accounts, all of which the wizard sets up. Keep the IDs from the test snippet it shows at the end.